A developer at a travel startup has been asked to let the company's AI agent work with its Airwallex account. Before writing anything herself, she wants to know which parts already exist and how an agent would reach the account's functions.

The listing for Airwallex AgentOS, a plugin in the Claude plugin marketplace, names three components. AgentOS bundles two of them together: pre-built finance Skills and MCP servers. The third is a public CLI, a command-line interface, and the listing gives its role directly: "A public CLI connects your agent to Airwallex's capabilities."

That answers both of her questions. The finance Skills come already built and are packaged with the MCP servers in the plugin, and the public CLI is the link between her agent and what Airwallex can do. To inspect the pieces, she can follow the "View source" link on the Airwallex AgentOS listing.